**Q: How does the `anthropic_beta_agent` data source show that a few tools are excluded as URL sources for web_fetch, and how long can that exclusion list be?**

Look at the `except` attribute. The Anthropic Terraform provider (in public beta) gives the Managed Agents agent's web_fetch `url_sources` two blocks for tool results: `client_tool_results` for custom tools, and `server_tool_results` for web_search and web_fetch. In each, `except` holds a `tools` list naming the tools whose results do not contribute URLs that may be fetched.

That list has between 1 and 128 entries, and every entry has a different name. An empty `except.tools` list is rejected. The way to leave out no tool's results is "all", not an exclusion list with nothing in it.